Installation settings in the Claude Enterprise Plugins API determine who can use an organization-owned plugin, either across the whole organization or for one group. They work normally while the organization's customer-managed encryption key is unavailable. The endpoints are `GET /v1/organizations/plugins/{plugin_id}/installation_settings`, plus `POST` and `DELETE` on `/v1/organizations/plugins/{plugin_id}/installation_settings/{target}`.